**`relevance_score` in `rerank_results`**

`relevance_score` is the field that the Python function `rerank_results` adds to each reranked document in the Claude Cookbook's "Retrieval augmented generation" guide (July 2, 2024). Its value is `100 - i`, where `i` is the document's zero-based position in the order that Claude chose. The top document scores 100, and each lower rank scores 1 less.

```python
for i, result in enumerate(reranked_results):
    result["relevance_score"] = 100 - i
```